Whenever Fatima writes sample maintenance requests to test her property-management prompt, they come out as neat paragraphs. Real tenants send her one hurried line, and the lease details arrive as rows from a database. The Claude Cookbook notebook "Generate synthetic test data for your prompt template" (Python, Claude API) aims at that gap. Its meta-prompt, the instruction asking Claude to invent a test case, has Claude note who will supply each variable "in prod", that is, in the live product. It offers three possibilities: written by a human end user, downloaded from a website, or extracted from a database. It also tells Claude to think about length, format and tone in addition to semantic content. With placeholders `{{REQUEST}}` and `{{LEASE_RECORD}}`, Claude is asked to work through these questions for each one in its `<planning>` tags before writing the values.